`CLAUDE_CODE_PLUGIN_KEEP_MARKETPLACE_ON_FAILURE` is an environment variable that Claude Code added in version 2.1.90 (April 1, 2026). It tells Claude Code to keep the existing plugin marketplace cache when `git pull` fails. The variable is useful in offline environments, since the cached marketplace survives the failed pull.